**Q: Can't I just give the model a `wait` tool so it keeps checking on a long MCP job?**

You can, at a cost. SEP-1686, the Model Context Protocol Tasks proposal created 2025-10-20, discussed this for a deep research tool split into `create` (start the job) and `get` (fetch its status or result). Agents sometimes failed to call `get` repeatedly, and adding a `wait` tool for the model worked around that.

The drawback is that the `wait` tool prevents the model from doing anything else concurrently. The proposal instead aimed at deterministic polling through tasks, which wrap a request for status checks and deferred result retrieval. It is preserved as a historical record of the experimental feature in the `2025-11-25` specification.